# Walkthrough: Extracting PDF Form Fields with the document-skills Plugin

A developer has a PDF form and wants Claude Code to pull out its fields. Anthropic's anthropics/skills repository, a collection of instruction folders called skills, has already been added to Claude Code as a Plugin marketplace.

**Installing.** The developer selects `Browse and install plugins` and then `anthropic-agent-skills`. The next choice is between `document-skills` and `example-skills`. The developer picks `document-skills`, the plugin used for this PDF task, and finishes with `Install now`.

**Asking.** Once the plugin is installed, mentioning a skill is all it takes to use it. The developer types a request modeled on the README's example: "Use the PDF skill to extract the form fields from `path/to/some-file.pdf`"

**Reading the skill's files.** Curious about how a complex skill is written, the developer opens `skills/pdf` in the repository. It is one of four subfolders, alongside `skills/docx`, `skills/pptx` and `skills/xlsx`, that hold the document creation and editing skills behind Claude's document capabilities. The README describes them as open source (Apache 2.0) and offers them as a reference for more complex skills in active use in a production AI application.

**Testing.** Before depending on the extraction for anything critical, the developer tests it thoroughly in their own environment, as the README instructs. Its disclaimer says the skills are for demonstration and educational purposes only. Although some of these capabilities may be available in Claude, what Claude actually implements and does may differ from what the skills show.